The binder-gauntlet skill in Anthropic's anthropics/life-sciences repository gives Claude two instructions about `sequence_profile.py`, its bundled script for profiling binder sequences. First, Claude should run it on the shortlist of designs every round instead of re-deriving the liability motif rules. Second, the first time the script is used in a new environment, Claude should run its self-test:

```
python3 "${CLAUDE_SKILL_DIR}/scripts/sequence_profile.py" --self-test
```

The output should end with "self-test passed".